**For a mock server in our test suite, I need the method and path of each basic environment call in Claude Managed Agents. Can someone lay them out?**

Five basic operations share two paths in Claude Managed Agents (beta). The collection path handles creating and listing, and the item path handles reading, updating and deleting one environment.

| Method | Path | Operation |
| --- | --- | --- |
| `POST` | `/v1/environments` | CreateEnvironment |
| `GET` | `/v1/environments` | ListEnvironments |
| `GET` | `/v1/environments/{environment_id}` | GetEnvironment |
| `POST` | `/v1/environments/{environment_id}` | UpdateEnvironment |
| `DELETE` | `/v1/environments/{environment_id}` | DeleteEnvironment |

GetEnvironment returns the environment's details, and DeleteEnvironment responds with 204. Your mock has to route `POST` by path, since it means create on the collection and update on an item. Real requests also carry `anthropic-version`, an API key and `anthropic-beta: managed-agents-2026-04-01`.